Gambit Robotics sees hardware as the next big wave for AI. Its reasoning, given in Anthropic's case study, is that as models get cheaper and more capable, the physical devices around them matter more. Co-founder Nicole Maffeo said: "If you're building hardware that operates in the real world, you need a model that can reason under uncertainty, maintain long-running context, and communicate clearly with humans. That's where Claude stands out."